The Lifesight connector for Claude can save named budget plans when a user requests it, but it cannot by itself make a plan the workspace default. That step requires separate human approval, and the approval is given inside Lifesight, the marketing measurement platform that holds the workspace. Saving a plan and making it the default are therefore two distinct steps.